**How much can I observe about Claude Managed Agents memory stores through webhooks alone? Hoping to log who made each store and every later change.**

Less than that. Memory stores emit three types: `memory_store.created`, `memory_store.archived` and `memory_store.deleted`. For your "who made it" column, note that `memory_store.created` fires both for stores you create and when an Anthropic-operated process clones one of your stores, so the event alone doesn't show that your code did it.

Changes inside a store are invisible to webhooks. There is deliberately no `memory_store.updated`, and individual memories and memory versions emit no events. For per-memory change tracking, poll the memory-versions endpoints. Re-archiving an archived store also emits nothing.